A `hooks.json` file for a Claude Code plugin can go wrong in several ways: broken JSON syntax, a missing required field, an invalid hook event name, a hook type other than command or prompt, a timeout value outside the valid range, a hardcoded path, or a prompt hook attached to an incompatible event. These seven areas make up the checklist of `validate-hook-schema.sh`, a script shipped in the hook-development skill of the plugin-dev toolkit in anthropics/claude-plugins-official.